An IT administrator at a university manages conference room systems and account provisioning, and she also wants to generate client code instead of writing requests by hand. She wonders whether the Claude plugin her developers use documents these less common areas.

It does. The `build-zoom-rest-api-app` skill in the Zoom plugin from anthropics/knowledge-work-plugins has two reference groups for them. Infrastructure contains `references/rooms.md` for Zoom Rooms, `references/scim2.md` for SCIM 2.0 provisioning APIs, `references/rate-limits.md` for rate limit details and `references/qss.md` for QSS, which stands for Quality of Service Subscription. Advanced contains `references/graphql.md` for the GraphQL API, which is in beta, `references/ai-companion.md` for AI Companion features, `references/authentication.md` as the auth reference and `references/openapi.md` for OpenAPI specs, Postman and code generation.

Her room and provisioning questions go to the Rooms and SCIM files, and code generation goes to the OpenAPI file.